Whenever her agent loses its link to a remote inventory service, Elena shuts the whole program down and starts it again. She would prefer a "try again" button in her admin panel that retries just that link.

The Claude Agent SDK has a call for this. The inventory service is a Model Context Protocol (MCP) server, which gives the agent external tools. To retry its connection manually, she calls `reconnectMcpServer()` in TypeScript or `ClaudeSDKClient.reconnect_mcp_server()` in Python.

The button is useful once the server reports `"failed"`, which happens after five reconnection attempts fail; it reports `"needs-auth"` instead when it needs authorizing again. A manual call isn't always required, because a failed HTTP or SSE server can recover through Claude Code's background retries after a transient error. She can check the outcome with `mcpServerStatus()` in TypeScript or `ClaudeSDKClient.get_mcp_status()` in Python.